`cma-backup.agekey` is the private half of the backup key for self-hosted Claude Managed Agents, and `cma-backup.agepub` is its public half. Generate them with the `age` encryption tool (version 1.4.0 or later), but only when you have no backup key already:

```bash
age-keygen -o cma-backup.agekey
age-keygen -y cma-backup.agekey > cma-backup.agepub
```

The private file is required for any restore, and it belongs somewhere apart from the backups. The public file encrypts the database dump made before an upgrade, so it stays in the directory where you run the backup.